`runner.deferToolCall()` holds a tool call until your loop body ends when the Anthropic TypeScript SDK's beta tool runner uses `runToolsEagerly`. Pass the call when you see it; it won't have started yet. `runner.deferredToolCalls` lists held calls without waiting, so read it after the stream ends. Here `anthropic` is the client, `listFiles` and `deleteFile` are runnable tools, `confirm` is your own function, and `break` means the held call never runs.

```ts
const runner = anthropic.beta.messages.toolRunner({
  model: 'claude-sonnet-5-6',
  max_tokens: 1000,
  messages: [{ role: 'user', content: 'Clean up the log files in /tmp/demo.' }],
  tools: [listFiles, deleteFile],
  stream: true,
  runToolsEagerly: true,
});

for await (const messageStream of runner) {
  for await (const event of messageStream) {
    if (
      event.type === 'content_block_start' &&
      event.content_block.type === 'tool_use' &&
      event.content_block.name === 'delete_file'
    ) {
      runner.deferToolCall(event.content_block);
    }
  }

  const held = runner.deferredToolCalls;
  if (held.length > 0 && !(await confirm(held))) break;
}
```